**Q: Honestly, this puzzles me. If I'm just clicking around an airline site and never type a thing, how would Netomi's system have any idea what I'm after?**

Puneet Mehta, Netomi's Founder and CEO, says it draws on three sources of context: what's happening in the world, what the brand already knows about you, and how you behave during the visit. A traveler might compare the same two itineraries repeatedly, or spend more time on seat availability than on ticket prices. Netomi brings such signals together within each brand's privacy and consent policies and keeps refining its picture as the visit goes on. When something is genuinely ambiguous, the AI can ask a quick question inside the experience itself.